**Thinking `display` and silence detection**

`display`, a field inside the Claude API's `thinking` parameter, controls whether an application can tell silent agent steps from talkative ones. A silent step is one that shows the user nothing. Under `"updates"` (beta `thinking-display-updates-2026-08-18`), each `thinking` block containing text is a progress update, so the loop can recognize that Claude spoke. Under `"omitted"`, all thinking blocks come back empty and the tally of silent steps is unreliable. Anthropic's Python example passes:

```python
thinking={"type": "adaptive", "display": "updates"}
```